**Can the wait tool be deferred like my other tools?** We set `defer_loading` on most entries in our big `tools` array. I figured any tool property works on any tool, including the wait tool for async tools.

That assumption fails here. On the Claude Messages API, the wait tool (`wait_20261101`) rejects `defer_loading` with a 400 error. The same error comes back for `strict`, `allowed_callers`, `eager_input_streaming` and the other optional tool properties. The one general property it accepts is `cache_control`, alongside its own `max_wait_seconds`.

Exclude this entry from whatever code decorates your tools, and send it in its plain form:

```json
{ "type": "wait_20261101", "name": "wait", "max_wait_seconds": 600 }
```

If a plain entry still returns a 400, check the model: async tools need Claude Opus 4.8 or newer.